To keep Claude Tag quiet in a Slack channel until a person mentions it, switch that channel from its default of `Respond automatically` to `Only when @-mentioned`. Members of the channel can get this done by asking Claude Tag directly in Slack, a route that is closed when `Channel member edits` has the value `Block`. In the admin console, the control is called `How Claude participates`. It has to be set channel by channel, because neither a workspace nor the organization has it.